**Spend limit on the default workspace on AWS or Google Cloud**

*We use Claude Platform on AWS, and a sister team is on Claude Models on Google Cloud (Anthropic managed). I thought any workspace could have a monthly spend cap, but can we put one on the default workspace?*

Not on those two platforms. A spend limit caps a workspace's monthly spending, and it is unavailable for the default workspace on both Claude Platform on AWS and Claude Models on Google Cloud (Anthropic managed). The default workspace is the one every organization has, which cannot be renamed, archived or deleted. Neither your team nor the Google Cloud team should plan cost control around a spend limit on it.